**Beyond commands and docs, what support should a Claude Code pilot group set up?**

Two more items appear on the pilot group's task list in Anthropic's guide "Scaling agentic coding across your organization." One is a place to talk: a dedicated Slack or Teams channel for sharing best practices, troubleshooting issues and holding broader discussion. The other is tooling: wrapper scripts that handle authentication for third-party tools, with AWS and GCP named as examples. The guide assigns both jobs to the pilot group itself, the 20-50 developers already comfortable with AI-assisted tools who begin the rollout.